**`call refused` and `result withheld` in Claude Code mods**

`call refused` and `result withheld` are two lines that Claude Code writes, in the transcript or the debug log, when it couldn't copy a value to or from a mod's hook that checks an action. A `tool.call` hook is one such hook. The two lines differ in whether the action ran:

* `call refused`: Claude Code refused the action in place of the hook.
* `result withheld`: whatever the tool did stays done, and Claude reads a note where the tool's result would have been.